With two tool classes finished for a Ruby running-club chatbot, one for race-day conditions and one for adding lap counts, the developer hesitates over the request: should the list contain the class names or objects built from them? Members should also see only Claude's written answer.

The Ruby SDK's tool runner (beta), which runs tools when Claude asks for them, expects instances. Call `.new` on each `Anthropic::BaseTool` subclass and pass the objects in `tools`, next to `model`, `max_tokens` and `messages`. To show only text, test each block of `message.content` with `block.is_a?(Anthropic::Beta::BetaTextBlock)`.

```ruby
client = Anthropic::Client.new

runner = client.beta.messages.tool_runner(
  model: Anthropic::Model::CLAUDE_OPUS_5_6,
  max_tokens: 1024,
  tools: [GetWeather.new, CalculateSum.new],
  messages: [
    {role: "user", content: "What's the weather in Boston? Also, what's 12 + 9 laps?"}
  ]
)

runner.each_message do |message|
  message.content.each do |block|
    puts block.text if block.is_a?(Anthropic::Beta::BetaTextBlock)
  end
end
```

Blocks of any other type are skipped by that check.